If you're on a Claude Team or Enterprise plan and can't find Google Calendar among your connectors, the plan itself isn't the obstacle, since all six plans (Free, Pro, Max, Ultra, Team, and Enterprise) include the connector. Organizations on Team and Enterprise have to switch it on first, and that step belongs to an Owner or Primary Owner. Until one of them enables the Google Calendar connector, it stays out of your list.